A nutrition app's developer wrote a script that launches separate agents for batches of restaurant menus and stitches the results together. She would like to retire it.

Dynamic workflows in Claude Managed Agents are meant for jobs that use more than one agent. Turning them on takes two steps. The agent config gains this field:

```yaml
multiagent: {type: "multiagent_20261001", workflows: {type: "enabled"}}
```

The system prompt then gains a line saying which kinds of tasks call for a workflow run, for instance: "Use a workflow run when the same extraction must be repeated across many menus."

Every agent in a run uses tokens, so the session needs a budget. A budget's amount is given in cents, meaning "500" is $5. For simple jobs, or when cost must stay low, dynamic workflows are better left off.